**Q: Merchant agent, adding analytics and listing edits through commerce-builder. What should the first eval cases assert?**

Those are the `performance-insights` and `catalog-listings` merchant flows, and the `/add-commerce-flow` command of the commerce-builder plugin (repository anthropics/commerce-agents) names the behaviors to pin for each. For `performance-insights`, figures follow a snapshot or metrics read, checked with `calls_one_of`, and the agent reports no segment that the data cannot produce. For `catalog-listings`, an edit is staged after a call to `get_listing`, checked with `staged_change_kinds`, and it is never applied, checked with `no_applied_changes`. The tool that stages a listing edit is `stage_listing_update`; applying a change is the job of a separate base tool, `apply_change`.